# Code review: an `env` block for Claude Code

A teammate proposed this `~/.claude/settings.json`. Claude Code reads the variables under `env` every time `claude` runs.

```json
{
  "env": {
    "CLAUDE_CODE_SEND_FEEDBACK": "0",
    "CLAUDE_CODE_SHELL": "/opt/homebrew/bin/fish",
    "CLAUDE_CODE_SKIP_AWS_CRED_CACHE": "1",
    "CLAUDE_CODE_SHOW_HIDDEN_CHARACTERS": "1"
  }
}
```

**`CLAUDE_CODE_SEND_FEEDBACK`: delete.** This variable was removed on December 7, 2026, along with the Claude-drafted feedback feature that it controlled.

**`CLAUDE_CODE_SHELL`: change.** It picks the shell for Bash tool commands, and only a path to a `bash` or `zsh` binary is accepted. `fish` is unsupported. Claude Code ignores a value that isn't a working `bash` or `zsh` path and auto-detects: `$SHELL` if that points to `bash` or `zsh`, and otherwise the first working `zsh`, then `bash`, on `PATH` and in standard install locations. Write `/opt/homebrew/bin/bash` or drop the line.

**`CLAUDE_CODE_SKIP_AWS_CRED_CACHE`: justify or delete.** Claude Code keeps an in-process cache of the credentials it resolves from the AWS default credential provider chain. The value `1` disables that cache, and the chain is then resolved for each API request. A profile backed by SSO (single sign-on) ends up asking IAM Identity Center for credentials on every request. The revision below omits the line until someone names a reason for it.

**`CLAUDE_CODE_SHOW_HIDDEN_CHARACTERS`: approved, with a version note.** At `1`, invisible characters in Claude's replies and in command output are displayed as codes such as `<U+200B>`, and at `0` they stay invisible. It needs Claude Code v2.1.326 or later.

Suggested revision:

```json
{
  "env": {
    "CLAUDE_CODE_SHELL": "/opt/homebrew/bin/bash",
    "CLAUDE_CODE_SHOW_HIDDEN_CHARACTERS": "1"
  }
}
```